**Claude was halfway through a long data job with the code execution tool, and the response stopped with `pause_turn`. I sent it back and Claude continued, but the files it had made were gone. What did I miss?**

Most likely the container ID. On the Claude API, a `pause_turn` stop reason means the API paused a long-running turn. Returning the response unchanged in your next request is the right way to let Claude pick up where it stopped, so that half was correct.

The follow-up request also needs the paused response's container ID, passed in the top-level `container` parameter. Leave it out and the request runs in a new container, which loses the files created earlier in the turn. In the Python SDK, the ID is available as `response.container.id`, so add `container=response.container.id` to your `client.messages.create` call.